**How a rewriting gateway triggers `bound to a different conversation`**

An LLM gateway that edits the `system` content, changes `tools`, or alters earlier entries in `messages` on a Claude Code request can make the API refuse thinking blocks from previous turns. The content no longer matches the request that generated the thinking, and the resulting `400` describes the block as `bound to a different conversation`. The gateway's own rewriting can be the cause in that case. The mechanism that compares the content and fails on a difference is the API's preserved thinking check.